**Forum thread: what can I still touch after submitting?**

**Question.** I submitted my Linked billing app (the Claude Platform OAuth beta feature where customers link an organization and I bill Claude API requests to it). The status is **In review**. I want to fix a typo in the name, add a tester, and move the homepage to a domain I bought yesterday. Which of these is possible, and what happens if Anthropic says no?

**Accepted answer.** Two of the three.

*The typo:* edit it and click **Save changes**. The Claude Console won't ask for confirmation, the status remains **In review**, and Anthropic reviews the corrected app in place of the original. Take care with the logo, which saves the instant it's uploaded or removed. The same no-dialog behavior applies in **Testing** and **Not approved**, and to a live app with a change under review.

*The tester:* the **Test users** list, which names who may link before launch, stays editable, and current testers remain connected.

*The domain:* not yet. During a review, the Console rejects a change unless the homepage and each non-local redirect URI are already on domains that your organization has proven, and it doesn't prompt you to prove a new one. Wait for the review to finish. In **Testing** the edit would have saved, because proof is checked there only when you publish.

*A rejection:* the app's page shows the result, and Anthropic usually emails whoever published. With **Not approved**, you can't republish by yourself. Your testers' connections continue, and you can still add or remove testers.